**Q: I only use Claude Code to ask one-off questions. What else do people do with it day to day?**

Claude Code has six common workflows worth knowing. Prompt recipes are reusable prompt patterns for exploring code, fixing bugs, refactoring, testing, PRs and documentation. Resuming a previous conversation lets one task span multiple sittings. Running parallel sessions with worktrees keeps concurrent edits from colliding. Planning before editing lets you review the approach before Claude starts the work. Delegating research to subagents keeps your main context clean. Piping Claude into scripts covers CI and batch processing.

Choose by the problem you have. If two sessions might edit at the same time, use worktrees. If a task won't be finished today, resume the conversation later. If you want to see the approach first, have Claude plan before it edits.